**Worked example: following one agent run in a Python streaming UI**

Suppose a chat tool asks an agent to find TODO comments, a job that may take several steps, and users should see progress along the way. The Python Claude Agent SDK streams tool calls incrementally, alongside text, when `include_partial_messages=True`, and this loop displays both:

```python
from claude_agent_sdk import query, ClaudeAgentOptions, ResultMessage
from claude_agent_sdk.types import StreamEvent
import asyncio


async def main():
    options = ClaudeAgentOptions(
        include_partial_messages=True,
        allowed_tools=["Read", "Bash", "Grep"],
    )
    in_tool = False

    async for message in query(
        prompt="Find all TODO comments in the codebase", options=options
    ):
        if isinstance(message, StreamEvent):
            event = message.event
            kind = event.get("type")
            if kind == "content_block_start":
                block = event.get("content_block", {})
                if block.get("type") == "tool_use":
                    print(f"\n[Using {block.get('name')}...]", end="", flush=True)
                    in_tool = True
            elif kind == "content_block_delta":
                delta = event.get("delta", {})
                if delta.get("type") == "text_delta" and not in_tool:
                    print(delta.get("text", ""), end="", flush=True)
            elif kind == "content_block_stop" and in_tool:
                print(" done", flush=True)
                in_tool = False
        elif isinstance(message, ResultMessage):
            print("\n\n--- Complete ---")


asyncio.run(main())
```

Assume the response holds a text block followed by a `Grep` call.

1. The text block's `text_delta` chunks print at once, since `in_tool` is false. Its `content_block_stop` prints nothing.
2. The `tool_use` block's `content_block_start` means the tool begins. The screen shows `[Using Grep...]` and the flag turns true.
3. Input chunks come as `content_block_delta` events of delta type `input_json_delta`. This UI ignores them, though it could display the input as it is generated.
4. `content_block_stop` completes the tool call, so " done" appears and the flag resets.
5. When the agent has finished everything, a `ResultMessage`, imported from `claude_agent_sdk`, triggers the completion banner.